About 150 words, capped at 200, is the length of the chat summary for the overnight plant report, followed by a line for each day record with key, `data_complete`, gap and storage status. The complete page goes to the dashboard, or, if publishing yields no URL, to `pulse-output/operations-<site>-<YYYY-MM-DD>.html`. Two cases put more in the reply: with neither a publish nor a writable file, the whole page is printed there, and a request choosing or omitting sections receives those sections in full. These are the output rules of the `morning-plant-pulse` skill in the Claude for Manufacturing plugin.